An enterprise seller stacks requirement on requirement: one industry, one city, a narrow size band and a specific technology. Her search through Claude returns three companies, far too few to fill her pipeline.

The Prospector usage guide in the Common Room plugin, found in the anthropics/knowledge-work-plugins repository, names this problem over-filtering and lists it among its common pitfalls. The threshold is 5. When a search returns fewer than 5 results, the guide tells Claude to suggest relaxing one criterion. Three results fall under that line, so the guidance is for Claude to propose loosening a single requirement, such as the city or the size band. If she agrees, the guide's iterative refinement approach treats the change as a filter adjustment to her existing search and not as a new one.